Tracing one request from start to finish is how a developer documents a construction-estimating tool that runs on Claude Platform on AWS. She gets stuck at the last step: after Claude answers, where do the prompt and the response end up, and whose rules govern them there?

With Enterprise Frontier Safeguards (EFS), which is in beta, the answer on Claude Platform on AWS is her own bucket. You bring your own storage and store your own data, under your own access policies and audit logging. Anthropic deletes prompts and responses promptly after the relevant response has been generated and they are written to your bucket.

She provides storage for Sealed Safety Data (encrypted prompts, responses, and model reasoning), Transcripts (readable copies), and Safety Correspondence (Safety Cases, Safety Notices, and Safety Case Responses). To begin, she turns on EFS for the workspace and chooses its storage and key.